The AI Companion Integration guide in the partner-built Zoom plugin (anthropics/knowledge-work-plugins) records several limitations of building on Zoom AI Companion. Most features of the AI Companion panel are not available via API. Some endpoints require an admin role. Summaries and transcripts take processing time and are not instant after a meeting. Real-time access through RTMS, the SDK for live transcript streaming, requires approval from Zoom.